Receipt of the study intervention determines how replacement is worded for consented, randomized subjects. Those who never got the intervention may be replaced, whereas those who received it and later withdrew or were discontinued are replaced or not according to an option the protocol author selects. This arrangement comes from the sample wording in Section 7.2, Participant Discontinuation/Withdrawal from the Study, of the NIH/FDA template kept in Anthropic's anthropics/healthcare repository for the clinical-trial-protocol skill.